So far, the only error handling in a parking-enforcement appeals tool is `if err != nil { return err }`. The tool is written in Go and summarises appeal letters with the Claude API, and its developer now needs different behaviour for different failures.

The Go SDK returns one type, `*anthropic.Error`, for every non-2xx response, which leads to a four-step shape: check `err != nil`, declare a variable of that type, unwrap with `errors.As`, then switch on the status.

```go
_, err := client.Messages.New(ctx, params)
if err != nil {
    var apierr *anthropic.Error
    if errors.As(err, &apierr) {
        switch apierr.StatusCode {
        case 404:
            // bad model ID / resource
        case 429:
            // back off and retry
        default:
            // other API error
        }
    } else {
        // transport-level error
    }
}
```

The `default` case catches the remaining API statuses, and the `else` branch catches transport failures. A 429 caused by a monthly spend cap is not retryable.